**OpenAlex: license and maintainer**

OpenAlex, a free and open index of scholarly research that Claude can search through a connector, offers its data under the CC0 license. The organization that maintains the data is OurResearch, which is a nonprofit. Both points appear in the OpenAlex entry on the Claude marketplace, next to its description of an index holding more than 250 million works and the citations between them.